**Q: Our team keeps all of its automation in workflow files in the repo. Can recurring Claude Code jobs live there too?**

Yes, through GitHub Actions, which runs Claude Code in your CI pipeline. It's the best choice in two situations. One is a task tied to a repository event, for example a pull request being opened. The other is a cron schedule that you want to keep next to the rest of your workflow configuration, such as a weekly dependency audit.

Write the prompt with care, because a scheduled task runs autonomously and can't ask you clarifying questions. Say what success looks like and what Claude should do with the results.